# What prompt caching keeps, for how long, and who can reach it

Prompt caching on Claude Platform saves time and cost by resuming from a prefix of the prompt that was processed earlier. Both ways of enabling it on the Messages API, automatic caching and explicit breakpoints, are eligible for zero data retention (ZDR). Anthropic does not store the raw text of prompts or of Claude's responses, with two exceptions: when a model's own data retention requirements apply, and where storage is needed to comply with law or combat misuse.

The cache consists of KV (key-value) cache representations and cryptographic hashes of the cached content. These exist in memory only and are not stored at rest. A standard entry has a minimum lifetime of 5 minutes and an extended entry has a minimum of 1 hour. Once that period passes, deletion follows promptly, though not at the exact moment of expiry.

Use extends an entry's life, because the lifetime is refreshed whenever the cached content is used. Developers cannot clear the cache by hand. A cached prefix goes away through automatic expiry, after at least 5 minutes of inactivity.

Access depends on the cache key, which is a cryptographic hash of the prompt up to the cache control point. A request can reach a particular entry only if its prompt is identical up to that point. Organizational boundaries apply on top of the key: two organizations that send exactly the same prompt never share a cache. Some platforms go further and separate caches between the workspaces of a single organization.